Headings in docx-js (the `docx` npm library) should be styled in `styles.default` for every level a document uses, such as `title`, `heading1` and `heading2`, according to Anthropic's docx skill. Each level needs its own font even with a document default, `before` and `after` spacing even if 0, and `keepNext`, since the built-in styles set none of them:

```js
heading1: { run: { font: "Arial", size: 32, bold: true }, paragraph: { spacing: { before: 240, after: 120 }, keepNext: true } }
```

For a table of contents, headings must use the built-in `HeadingLevel.*`; custom heading styles won't appear unless `outlineLevel` is set.